**Troubleshooting entry: one feature is refused in a HIPAA-enabled organization, and others aren't**

**What you see.** A Claude API request from an organization with HIPAA readiness enabled fails with status `400`:

```json
{
  "type": "error",
  "error": {
    "type": "invalid_request_error",
    "message": "The requested features are not available for HIPAA-configured organizations: code_execution."
  }
}
```

Meanwhile, a request that uses the web fetch tool succeeds.

**Fixing the failure.** The message lists the refused features. Remove them and retry. A workload that doesn't require HIPAA readiness can use those features from a separate organization.

**Interpreting the success.** It shows nothing about coverage. Protected health information (PHI) must not go through any feature that Anthropic's eligibility tables mark "No" for HIPAA, and the API shouldn't be trusted to stop such a feature unless its Details entry says otherwise. Some ineligible requests return a `400`, and others go through. The browser use tool, for instance, isn't covered and isn't blocked.

**A common misreading.** The web fetch tool is rated "Yes" for zero data retention (ZDR), which is easy to mistake for HIPAA coverage. Its HIPAA rating is "No", and the HIPAA Implementation Guide lists it as not covered. Eligibility for ZDR and coverage under a Business Associate Agreement (BAA) are separate questions, and a ZDR arrangement doesn't block a feature like this one.

**If the agent runs in Claude Managed Agents.** The platform features table describes the Messages API. No feature in Managed Agents is eligible for HIPAA readiness, and the exception for self-hosted Managed Agents concerns legacy ZDR only.

**Prevention.** Before sending PHI through a feature, check the signed BAA and the HIPAA Implementation Guide along with the tables.